An office manager at a ten-person animal shelter dreads a long round of paperwork to prove that the shelter qualifies for a discount on Claude. How verification works for Claude for Nonprofits depends on the plan. Team plan customers, meaning organizations with up to 150 seats, complete a quick verification of about 2–3 minutes through Goodstack, Anthropic's partner. Once the organization is approved, an email arrives for finishing setup, and the discount is already applied. That is the route for the shelter. A much larger organization buying the Enterprise plan follows a different one: Anthropic's nonprofit sales team verifies Enterprise customers directly, as part of the sales process.